**`default_inference_geo` and `workspace_geo` in `anthropic_workspace`**

`default_inference_geo` and `workspace_geo` are read-only Strings in `data_residency`, the nested data residency configuration of the Anthropic Terraform provider's `anthropic_workspace` data source. `default_inference_geo` is the inference geo applied when requests omit the parameter, and its available values are "global" and "us". `workspace_geo` is the geographic region for workspace data storage. Its one available value is "us", and it is immutable after creation.